An analyst who needs SQL written, statistics run, dashboards built and the work validated before sharing can use a Claude plugin made for querying, visualizing and interpreting datasets. Connectors tie it to Hex, Definite, Amplitude, Jira, BigQuery, Databricks and Snowflake. Anthropic calls it simply data and publishes it in the anthropics/knowledge-work-plugins repository.